A learner looking for Claude Academy material on guiding extended Claude Code sessions should open the lesson called "Steering long sessions". It belongs to the course "Claude Code in action", where it comes first in the lesson list. No other lesson shares its section, which carries the title "Steer the work".